Three AWS values sit in Daniel's terminal: an access key ID, a secret access key and a session token. He administers a small logistics company's account and wants to check from the command line whether Anthropic has written to the organization, but he doesn't know where each value goes.

For the beta List Review Notices endpoint on Claude Platform on AWS, which lists Anthropic's compliance review notices, the values go to two places. The key ID and the secret are joined by a colon and handed to curl's `--user` option. The session token travels separately, in the `x-amz-security-token` header.

```bash
--user "$AWS_ACCESS_KEY_ID:$AWS_SECRET_ACCESS_KEY" \
-H "x-amz-security-token: $AWS_SESSION_TOKEN"
```

Daniel adds both lines to a GET request for `https://aws-external-anthropic.$AWS_REGION.api.aws/v1/compliance/review/notices`, together with `--aws-sigv4 "aws:amz:$AWS_REGION:aws-external-anthropic"`, the `anthropic-workspace-id` header and `anthropic-version: 2026-10-21`.